**Telling an agent mid-session to follow a new convention**

Say an agent is well into a coding session in Claude Managed Agents (beta) and the operator wants it to follow a new naming convention, stated with system-level weight. Editing the agent's `system` field won't work for this session, as that field is locked for the session's whole lifetime. Extra guidance can still be added on top, provided the session's model supports the mechanism. To do so, send the session a `system.message` event.